**The `name` field of a service account**

In the Admin API, a service account's `name` is a slug made of lowercase letters, digits, and hyphens, and no other service account in the Claude Console organization may share it. A service account is a non-human member used for CI jobs and backend services. The example uses the Anthropic Python SDK (`anthropic>=1.1.0`) with the `org:admin` OAuth credential these endpoints require.

```python
service_account = client.beta.organization.service_accounts.create(
    name="ci-research-20260826-180659",
    description="Deploy pipeline for the research team",
)
```